`block.thinking` is the field with the extended thinking text of a Claude API response in the beta Rust SDK. It belongs to `ContentBlock::Thinking(block)` entries in `message.content`. Answer text arrives in other entries, `ContentBlock::Text(block)`, under `block.text`, so each kind is read from its own match arm.

```rust
use anthropic::types::messages::ContentBlock;

for block in &message.content {
    match block {
        ContentBlock::Thinking(block) => println!("Thinking: {}", block.thinking),
        ContentBlock::Text(block) => println!("Response: {}", block.text),
        _ => {} // always required
    }
}
```